The `/validate-data` skill in Anthropic's Data Analyst plugin gives five cross-validation techniques for sanity-checking results. The first is to calculate the same metric two different ways and verify that they match. The second is to spot-check individual records by picking a few specific entities and tracing their data manually. The third is to compare to known benchmarks such as published dashboards, finance reports or prior analyses. The fourth is to reverse engineer the result, and the fifth is to run boundary checks.